The three Fable releases, Claude Fable 5, Claude Fable 5.1 and Claude Fable 5.2, have a common base API surface. Thinking is always on. Prefill is unsupported, and so are sampling parameters. A response can end with the `refusal` stop reason, and the minimum for caching is 512 tokens. All three use one tokenizer and offer a 1M-token context window with 128K maximum output. On Claude Fable 5.2, effort defaults to `high`.